Devon, a procurement analyst, has been asked to write two lines on each vendor whose plugin his team wants to add to Claude. One name on the list is unfamiliar, and he needs to say what the company actually offers.

The vendor is Apify, and its listing in the Claude marketplace on claude.com answers the question in one sentence. According to that listing, Apify is "the world's largest marketplace of tools for web scraping, crawling, data extraction, and web automation." So Apify is itself a marketplace, holding many tools, and those tools cover four kinds of work: scraping, crawling, extracting data and automating tasks on the web.

Because "world's largest" is the listing's description, Devon attributes it in his note: "Per its Claude marketplace listing, Apify is the world's largest marketplace of such tools."